**My Claude support chatbot keeps picking up new responsibilities. Time to add more layers to the architecture?**

Your architecture can evolve as the chatbot grows more complex, but consider two lighter options before adding layers. The first is prompt engineering: make sure you are getting the most out of your prompts and have optimized them. The second is adding more tools to the prompt, which can include prompt chains, and checking whether that achieves the functionality you need. Tools let Claude use your APIs, for example to look up customer information, retrieve order details, or cancel orders for a customer. If the chatbot handles incredibly varied tasks, you might then consider a further layer, such as a separate intent classifier that routes the initial customer query.